**Q: My store has a `notes` folder and a `notes-archive` folder. How do I list just the first without pulling in the archive?**

Pass `path_prefix="/notes/"`. When you list memories in a Claude Managed Agents (beta) memory store, `path_prefix` scopes the results to one directory. It matches whole path segments, so `/notes/todo.md` is returned and `/notes-archive/todo.md` is not, even though both paths begin with the same letters. The value must end with `/`. In Python:

```python
page = client.beta.memory_stores.memories.list(
    store.id,
    path_prefix="/notes/",
)
```

Listing the archive takes a separate request with `path_prefix="/notes-archive/"`, while `path_prefix="/"` covers both folders along with the rest of the store.